**I've built plenty of decks programmatically. What does the Content Area Boundaries part of a ppt-template-creator skill record, and why bother with it?**

In a skill generated by ppt-template-creator (Anthropic's anthropics/financial-services repository), Content Area Boundaries documents the safe zone for custom content on a layout:

```
Content Area (for Layout [N]):
- Left margin: [X]" (content starts here)
- Top: [Y]" (below subtitle placeholder)
- Width: [W]"
- Height: [H]" (ends before footer)

For 4-quadrant layouts:
- Left column: x=[X]", width=[W]"
- Right column: x=[X]", width=[W]"
- Top row: y=[Y]", height=[H]"
- Bottom row: y=[Y]", height=[H]"
```

The purpose is to prevent overlap. Custom textboxes, tables and charts must stay within these boundaries so that they do not cover template placeholders such as titles, footers and source lines. The top sits below the subtitle placeholder, and the height stops before the footer.